An industrial-control security team, verified for access to Claude Mythos 5.2, wants its assistant to read photos of equipment panels together with about 600,000 words of vendor manuals and then draw an annotated picture.

Part of that plan fits. Claude Mythos 5.2 accepts both text and images, so the photos can go in as they are. It returns text only, so the annotations come back as writing.

The manuals are too long for one request. The context window is 1M tokens, which on the current tokenizer, introduced with Claude Opus 4.7, is roughly 555k words or 2.5M Unicode characters. The team's estimate came from the older figure of about 750k words per 1M tokens, which describes models before Claude Opus 4.7. The developer needs to trim or split the manuals.